# Questions and Answers on the ERP Connector in Claude for Manufacturing

**Which systems does the connector cover?**
In the Claude for Manufacturing plugin, found in the anthropics/claude-plugins-official repository, the ERP (enterprise resource planning) connector covers Oracle NetSuite and Infor M3. The shared file `shared/erp-connectors.md` says that "the ERP" in any skill means whichever one is live for the plant. Each plant runs just one, named on the `### Systems` line of its profile.

**Does a plant on Infor LN or Infor CloudSuite Industrial use it?**
No. The plugin notes that both are separate products from Infor M3. They fall outside this connector and are kept in the `custom-connector` registry.

**Does testing the M3 connection touch business data?**
It does not. The test, `MNS150MI_GetUserData_CurrentUser`, brings back the `Company`, `Division`, `Facility` and `Warehouse` of the signed-in user.

**Can a skill call any M3 transaction it finds?**
Only the calls in the file's record-by-record table are permitted. That table lists every record the plugin reads next to the matching NetSuite record and M3 call.

**Which transactions are named as not called?**
There are three:

```
MMS200MI_GetItmPrice
OIS100MI_SearchQuotation
OIS100MI_SearchLine_LimitedOutput
```

**What follows for quotes and order lines?**
With `OIS100MI_SearchQuotation` unused, documents holding prior quotes are the only supply of quote history. With `OIS100MI_SearchLine_LimitedOutput` unused, customer order lines are taken from the material plan and from delivery lines, which `MWS411MI_LstDelLnByOrd` returns.